Every morning Luis types the same reminders into Claude Code: the services communicate through a queue, and tests must run before a change is called finished. In long sessions, Claude sometimes seems to lose those reminders.

They belong in CLAUDE.md, a markdown file of persistent instructions that Luis writes for Claude. Claude Code loads it at the start of every session as a user message after the system prompt. It is the place for project conventions, architecture notes, and "always do X" rules:

```markdown
- Services communicate through the queue, never directly.
- Always run the tests before finishing a change.
```

The file also addresses the forgetting. Compaction, the automatic summarization of a long conversation, may drop instructions given only in chat. A project-root CLAUDE.md survives compaction and is re-read fresh from disk afterward.